**Q: I'm reusing the Cookbook's "percent of prompt cached" metric for my Claude API logs. What exactly does it divide by?**

The Claude Cookbook prompt caching tutorial (August 14, 2024) divides cache reads by regular input plus cache reads, using fields from the response's `usage` object:

```python
cache_read_input_tokens / (input_tokens + cache_read_input_tokens) * 100
```

Tokens written to the cache, reported as `cache_creation_input_tokens`, are left out of the total. This shows up on cache-writing turns. In the tutorial's `claude-sonnet-4-5` conversation, turn 1 wrote 187,360 tokens yet printed "0.0% of input prompt cached (3 tokens)". Turn 2 had 3 regular input tokens, 187,360 cache reads and 36 cache writes, and it printed 100.0% of 187,363 tokens.